Halting the agent's current turn and ending its workflow runs are different things in Claude Managed Agents (beta). A client has an event for the first and none for the second. Aiming the event at a thread that belongs to a run has no stopping effect either. The event is `user.interrupt`, and it stops the turn when `session_thread_id` is omitted or names the primary thread, while leaving the runs open.